Digging further into investment themes, opportunities and risks by asking follow-up questions is one use of Capital Group's twice-yearly Outlook inside Claude. A user first explores the Outlook and then continues with questions about it. This is offered by the Capital Group plugin in the Claude Marketplace, and it calls for a Capital Ideas Pro account from Capital Group.